The backend of a birdwatching companion app created its agent weeks ago without a complaint from the API. Today, the first time a session goes to look up a warbler's range online, the run halts. The developer's code waits a minute, expecting a second attempt that never comes.

Claude Managed Agents (beta, header `managed-agents-2026-04-01`) validates `web_search` and `web_fetch` settings more than once. The API checks them when an agent is created or updated, and the session checks them again when it first initializes the tool. A setting that passed earlier may no longer be valid by then. In that case the session emits a `session.error` event and returns to `idle`, with no retry.

Waiting does nothing here. The app should watch for `session.error`, correct the setting by updating the session's tools, update the agent too, and send a new `user.message`.